**CI workflows that don't start on Claude's commits**

If commits pushed by the Claude Code GitHub Action don't trigger a repository's CI workflows, check which GitHub identity the action uses for commits and comments. GitHub does not start CI workflows for commits made with its automatic `GITHUB_TOKEN`. That token's advantage is that it requires no app creation or installation. In a setup that uses a cloud provider (Amazon Bedrock, Google Cloud's Agent Platform, or Microsoft Foundry), the other two identities available are a custom GitHub App and the official Claude GitHub App.